After each humidity reading comes back, a greenhouse-control agent on Claude Fable 5.2 sometimes needs a one-off caution. The developer's draft attaches a sensor photo to the caution and marks it as the prompt-cache breakpoint. Neither addition is allowed.

With the Claude API beta `mid-conversation-system-clear-at-2026-08-21`, the one-turn reminder is a turn-scoped system message, appended right after the `tool_result` message it concerns:

```json
{"role": "system", "clear_at": "next_user_message", "content": "Do not open the vents on this step."}
```

Such a message carries `text` content only, so the photo cannot go in it. It also takes no `cache_control` marker, so the cache breakpoint goes on the user turn before it. Once sent, the reminder stays byte for byte, because preserved thinking checks later `thinking` blocks against it. On Sonnet 5.5, reminders should not follow every tool result.